Changing the reply mode of a channel that several Enterprise Grid workspaces share is one situation where a rejected request might still have worked, so read the channel afterward to check. Setting up a channel is the other: the channel might have been set up, and the response then carries `slack_channel_set_up_settings_conflict`. Outside those two cases, the beta Claude Tag API for Claude Enterprise organizations applies none of the changes in a request that ends in `409`.